**At what point does a customer's bucket become bound to our Anthropic org in EFS? Is it different for S3 and Google Cloud Storage?**

The binding starts with the first successful attach. Under Enterprise Frontier Safeguards (EFS) on Claude Platform, a customer's bucket is tied to your Anthropic organization from then on, and this holds for both Amazon S3 and Google Cloud Storage.

Keep this in mind before you create the workspace linked to that customer, where you select their bucket for storage. During the beta, also talk to your Anthropic account team before attaching a customer's bucket, because the attach can affect whether Transcripts and Safety Cases arrive in your organization's buckets, including your own.